To guarantee that a long multiagent session on the Claude API never launches more than a set number of subagents, the harness has to count across the entire session. A limit on each Workflow tool call, which is what the Python orchestration mode example has, starts fresh with every call. Production harnesses typically keep one tally of every subagent launched and refuse to exceed a hard ceiling, which protects the quota from a plan that keeps growing. This addition is known as budget enforcement, and the small example does not include it.